**Q: I figured the Zoom plugin's `scribe` skill would handle sentiment and escalation flags on our support calls along with the transcript. Is that how it's meant to work?**

No. The `scribe` skill in the partner-built Zoom plugin for Claude sets a guardrail for its customer support voice-to-insights pipeline: `scribe` stays focused on transcription. Sentiment analysis, keyword detection, escalation logic and QA scoring run in your own downstream services after the transcript is generated. The pipeline has four steps. Ingest call recordings from storage or exported meeting assets, transcribe them with `scribe`, store the transcript together with speaker and timing metadata, and then run your analytics. The scenario fits when support recordings should feed operational analytics instead of stopping at raw transcript text.